Hana's team at an insurer has built web endpoints that release, check and roll back the customer portal, one per environment. She needs Claude Code to see them as tools, and she doesn't want tokens pasted into the repository.

Each endpoint is declared as an HTTP MCP server in the project's `.mcp.json`, under `mcpServers`, with four fields: `type`, `url`, `headers` and `timeout`. The staging entry looks like this:

```json
{
  "mcpServers": {
    "deploy-staging": {
      "type": "http",
      "url": "https://deploy.example.com/mcp/staging",
      "headers": { "Authorization": "Bearer ${DEPLOY_STAGING_TOKEN}" },
      "timeout": 600000
    }
  }
}
```

The header refers to a variable rather than the secret itself, and the timeout is in milliseconds, here ten minutes. Hana adds `deploy-dev` and `deploy-prod` beside it in the same shape. Every environment's server gets its own token variable: `DEPLOY_DEV_TOKEN`, `DEPLOY_STAGING_TOKEN` and `DEPLOY_PROD_TOKEN`.